**Q: Is there a way to work on my Google Merchant Center account from inside Claude?**

Yes. The Claude marketplace lists a plugin called Google Merchant Center by Markifact, and its purpose is to let you fix, manage and report on Google Merchant Center in Claude. Those three verbs describe its scope. Fixing means dealing with disapproved products. Managing means updating products, promotions and shipping. Reporting means looking at product performance, price benchmarks and best sellers. The plugin works through Markifact, and its listing says that every change waits for your approval. The marketplace page for the plugin has an "Add to Claude" link, which opens in a new tab.